**Getting facts that Claude's training doesn't contain**

Some questions depend on information that appeared after Claude was trained, or that its training never included. Ordinarily a person has to look those facts up. An engineering consultancy checking the clauses cited in a proposal against official sources faces this kind of legwork. A developer building on the Messages API can have Claude do it during the request itself: Claude runs searches on the web and bases its reply on the results. The feature that provides this is the web search tool, whose tool name is `web_search`.